Claude Fable 5.2 applies two Messages API rules to every request: adaptive thinking is always on, and forced tool use isn't supported. Their effect on a migration depends on the starting model.

| Migrating from | Breaking rules |
| --- | --- |
| Claude Fable 5.1, Claude Mythos 5.1, Claude Opus 5.6, Claude Opus 5.5 | Neither |
| Claude Fable 5, Claude Mythos 5 | Forced tool use only |
| Claude Opus 5 or an earlier Claude Opus model | Both |

Forced tool use means `tool_choice` set to `{"type": "any"}` or `{"type": "tool", "name": "..."}`.